An issuer with a path moves the file you edit. When OAuth metadata is rewritten to send Claude through a Claude Enterprise MCP tunnel and the new `issuer` has a path such as `/realms/example`, the edits go in `/.well-known/oauth-authorization-server/realms/example`. Without a path, they go in `/.well-known/oauth-authorization-server`, or in `/.well-known/openid-configuration` on a server that publishes only that. These rules pick the authorization server's document in the split metadata method.